**How do I get my CSV into Claude's code sandbox so it can analyze it? Python SDK.**

It takes three steps. Upload the file through the Files API, point to it in your user message with a `container_upload` content block holding the file's ID, and include the code execution tool in the request. The instructions go in a text block next to the upload block:

```python
client = anthropic.Anthropic()

file_object = client.files.upload(file=Path("data.csv"))

response = client.messages.create(
    model="claude-opus-5-6",
    max_tokens=4096,
    messages=[
        {
            "role": "user",
            "content": [
                {"type": "text", "text": "Analyze this CSV data"},
                {"type": "container_upload", "file_id": file_object.id},
            ],
        }
    ],
    tools=[{"type": "code_execution_20250825", "name": "code_execution"}],
)
```

The `file_id` value is the `id` on the object returned by the upload. The same steps apply to other data files, such as Excel workbooks or images.